**A `400` error on large event batches in Managed Agents 0.20.0**

If a client gets a `400` error when it sends many events at once to self-hosted Claude Managed Agents 0.20.0, count the events in the request. A large batch that worked on 0.18.0 can be rejected after the upgrade. Break the batch into smaller requests so that none carries 51 events or more. The cause is the release's per-request event limit, which allows at most 50.